An outdated Claude Code plugin can be on either of two machines when the desktop app session runs over SSH: the remote host or your computer. For a marketplace-installed plugin that isn't on your claude.ai account, check both by opening one terminal on each and listing the plugins. Update it in every terminal where it appears, once for each of its scopes:

```shell
claude plugin list
claude plugin update formatter@my-marketplace --scope project
```

A new desktop app session then loads the updated version.